**Tuning reasoning once the counts are printing**

An agent that ends each turn with a line like `Turn: 733 output tokens, 148 for thinking` (a figure from one Claude Opus 5.5 run) already has what it needs for tuning. That line sums token usage across the turn's Claude API requests, so a second run with a different setting can be compared against it directly. For an agent with adaptive thinking, the setting that makes Claude think more or less is effort.